# Decision Guide: Bringing Claude into Analytical Work

**Have you already done this kind of analysis yourself?**
Test before you rely on AI. Checking AI against work you previously completed suits any analytical task you might delegate, including budget forecasting, outcome tracking, donor analysis and survey synthesis. The sequence is to test, validate what works, and then apply it with greater confidence. The test may also show that a task should not be delegated at all.

**Are you uncomfortable with data and unlikely to notice process gaps?**
Use AI to brainstorm and implement solutions, treating it like a data analyst colleague. Describe your question or idea and ask it to help you understand what a solution might be. Because AI models are good at coding, tasks like building Excel formulas and cleaning up the format of messy data are a natural fit. Ask for explanations as you go until you can follow the process and make sense of the result.

**Has your approach passed its test, and do you now have new data?**
Go ahead, while keeping the responsibility with you. Validation raises confidence without removing your obligations: confirm that the numbers make sense given what you know, take accountability for the final report, and be open about the part AI played in the analysis.

**Which way of working in the Claude desktop app matches the job?**
The app provides three:

| Way of working | Purpose |
|---|---|
| Chat | Working with Claude turn by turn |
| Cowork | Handing work off to Claude |
| Claude Code | Building software |